An engineer maintaining the Terraform folder for a Google Cloud customer-owned storage bucket, part of Enterprise Frontier Safeguards (beta), might be tempted to force a grant to be replaced or to trim the configuration. Both moves put the data and Anthropic's access at risk. Leave the file's labels, grants, roles and rules exactly as they are, and don't strip `prevent_destroy` out of it. The two commands never to aim at a grant are `terraform apply -replace=...` and `terraform taint`.